Four things about a Claude Code plugin slash command can be configured in the frontmatter at the top of its file: the short text shown in /help, the hints about arguments shown to the user, the tools pre-approved for the command, and an override of the model. In that order, the fields are `description`, `argument-hint`, `allowed-tools` and `model`. This list comes from the frontmatter reference in example-plugin's `example-command.md`, in the GitHub repository anthropics/claude-plugins-official.